Claude's three build paths can be told apart with a single question: how much control should the developer keep, and how much of the implementation should go to Anthropic? The Messages API answers with the most control, leaving the agent loop, tools, and infrastructure to the developer. Claude Managed Agents answers with the most offloading, since Anthropic hosts the loop, tool execution, and runtime. The Claude Agent SDK lands in the middle, providing the loop and tool execution in a developer-operated process.